A contractor set up a tunnel to the Claude apps gateway so she could work from a café, and it worked even though `allow_cidrs` lists only private ranges. The administrator, Lena, is puzzled that the allow list let the traffic through.

The gateway judges a request by the client address it resolves. When a load balancer, port-forward, or tunnel relays traffic and isn't listed in `listen.trusted_proxies`, the gateway sees the relay's address, which is usually private. A private allow list therefore accepts the relayed traffic. The warning about public clients, which runs while `allow_cidrs` is empty, misses such traffic for the same reason.

If the relay belongs in `listen.trusted_proxies`, Lena should list it there in `gateway.yaml`. Whatever she decides about the list, the gateway and everything in front of it must stay unreachable from the public internet.